The recommended starting point for built-in tools in Claude Managed Agents keeps six tools on, two off, and has the server judge each call. The two that stay off are the ones that fetch URLs and search the web; they are turned on only when a job needs them. Server-side judgment comes from the `auto` policy, which has to be set explicitly. Both choices fit in a single `agent_toolset_20260401` entry:

```json
{"tools": [{"type": "agent_toolset_20260401", "default_config": {"enabled": true, "permission_policy": {"type": "auto"}}, "configs": [{"name": "web_fetch", "enabled": false}, {"name": "web_search", "enabled": false}]}]}
```